An insurance broker's developer has a Claude support chatbot working on a laptop. It consists of Python functions called from Streamlit, a Python framework used here for the chat interface, and it starts like this:

```bash
streamlit run app.py
```

Now the broker wants real customers chatting with it live. Python functions callable inside a Streamlit environment are not enough for that, because deploying Claude as a real-time support chatbot requires an API service.

The work has two parts. First, the developer creates a simple API wrapper around the code, for example with Flask or FastAPI, turning it into an HTTP service that takes the user's input and returns the reply. Second, the developer builds a user-friendly web UI through which customers interact with the Claude-powered agent.